**My history filter keeps blocks of type `thinking`, `text` and `tool_use`. Occasionally returning a tool result gives a 400. What am I missing?**

Your filter omits `redacted_thinking`, a second block type that can appear in Claude's assistant message. When you return a tool result through the Claude API, every `thinking` block and every `redacted_thinking` block has to go back, in the original order. Keeping `thinking` while dropping `redacted_thinking` leaves the turn incomplete and can return a 400 error.

Other alterations are also rejected: editing blocks, reordering them, or dropping some blocks of a run returns a 400 error. Removing the filter for this message solves the problem, because an assistant message sent unchanged lets Claude continue from its reasoning.